**Which parts of AI output need the most checking**

A quoted sentence, an exact figure, a link, a publication date, a cited source or a person's name deserves more checking than general explanation in an AI-generated answer. Made-up content clusters in details like these, so the need to verify rises as a claim becomes more exact. Claude Academy's AI Capabilities and Limitations course sums this up, in its Next Token Prediction lesson, by saying that fabrication concentrates in specificity.